The `<frontend_aesthetics>` prompt, Anthropic's design guidance for Claude from November 12, 2025, closes with a call for variation. Anthropic's authors added it to keep Claude from converging on a different local maximum, explaining that a model explicitly told to avoid certain patterns can still default to other common choices. The closing lines are:

```
Vary between light and dark themes, different fonts, different aesthetics. You still tend to converge on common choices (Space Grotesk, for example) across generations. Avoid this: it is critical that you think outside the box!
```